**Q: I need credentials for our Claude deployment in Microsoft Foundry. How do I fetch the key, and is it fine to check it into our private repo's config file?**

In the new Foundry portal, select **Build** in the upper-right navigation, then **Models** in the left pane. Open your Claude deployment and go to the **Details** tab. Copy the **Key** value, which is your API key. The same tab lists **Target URI**, your endpoint URL.

Don't commit the key. API keys should never go into version control or be shared publicly, because anyone who has the key can make requests to Claude through your Foundry resource. An environment variable keeps it out of the repository: the Foundry client in Anthropic's SDKs reads `ANTHROPIC_FOUNDRY_API_KEY` automatically when that variable is defined.